ui-reviewer is a subagent template for frontend accessibility and UX review in the claude-automation-recommender skill of Anthropic's claude-code-setup plugin. A subagent is a specialized Claude instance with its own context window and tool access. The skill recommends ui-reviewer when it detects a React, Vue or Angular frontend, a `components/` directory, or a user-facing UI rather than just an API project. The template is meant to catch accessibility issues, UX problems and responsive design gaps, using sonnet with Read, Grep and Glob.